**How long is the "AI Capabilities and Limitations" course on Claude Academy, and is there anything at the end to show I finished it?**

"AI Capabilities and Limitations" on Claude Academy consists of 13 lessons. A course quiz follows the thirteenth lesson, and the course outline lists a completion badge after the quiz. The quiz and the badge sit outside the lesson count, so the full sequence is 13 lessons, then the quiz, then the badge. The lessons themselves begin with "Intro to AI Capabilities and Limitations" and finish with "Next Steps", which is the last one before the course quiz.